Skills in Claude can be used on six plans: Free, Pro, Max, Ultra, Team, and Enterprise. A skill is a package of instructions, and sometimes code, that gives Claude specialized knowledge or a workflow. On every plan the feature depends on code execution, which must be enabled. Two further groups have skills in beta: people who use Claude Code, and all API users who use the code execution tool.